Jason Clinton, Anthropic's Deputy CISO, says AI brings both a challenge and a solution to the deploy stage. Fewer vulnerabilities reach that stage, but those that survive are among the most subtle and difficult to catch. AI models, he writes, are better at the multi-step, cross-component reasoning that can catch a greater percentage of such complex flaws. His July 21, 2026 article gives an example: in February, Anthropic disclosed that Claude had discovered and helped fix more than 500 high-severity vulnerabilities in open-source software (OSS).